Recording whether an IP practice is aggressive, measured or conservative about enforcement, and what actually triggers action, takes more than the 2-minute quick setup of the ip-legal plugin offers. A user who spends 15 minutes gets that real posture captured, together with a portfolio register, an outside-counsel roster, an OSS (open source) acceptable-use policy, a brand watch list and watch service, and an approval matrix covering each letter type. The `cold-start-interview` skill in anthropics/claude-for-legal offers this as the full setup.